**Q: Honestly, I don't know half the due dates for our subsidiaries. Will the claude-for-legal entity-compliance skill fill in the gaps for me during setup?**

No, it marks them instead. When initialising, Anthropic's entity-compliance skill (in the corporate-legal plugin) has Claude work through every jurisdiction where an entity is registered, domestic or foreign, in a set order. Claude first asks whether you have a current compliance report from your registered agent, which the skill calls the most authoritative source. Without one, Claude asks what you know, namely filing type, due-date basis, last filed date and typical fee, and records your answers.

For anything you don't know, that entity-and-jurisdiction entry is flagged `unknown`, and dates are not populated from a cached reference. Your next step is to confirm those items with the registered agent or the Secretary of State.